**What long-document work costs per million tokens**

$2.50 per million output tokens and $0.50 per million input tokens are the figures to budget when prompts run past 100,000 tokens on Claude Haiku 5.5. If prompt caching is used with those long prompts, a cache read costs $0.05 per million tokens. Writing to the cache costs $0.625 per million for the 5-minute option and $1 per million for the 1-hour option.